**I type the same call-prep request into Claude every morning. Is there a way to automate that?**

Use Claude's scheduled tasks, which run work you do on a regular schedule, such as call briefs each morning or a weekly pipeline summary. Don't schedule an untested request, though. Ask for the day's briefs in a chat first, and when they read the way you want, set up that same request as a scheduled task.

Two checks remain yours. Verify a point in a brief against its source before you use it on a call. Scheduled tasks also have their own approval mode, and a new one may be set to act without asking, so open the task after creating it and check its mode.